Adam Ward, a marketer at Anthropic, starts Claude Code projects with a particular opening prompt. He tells Claude that although he is not technical, he has a specific challenge, and that Claude should treat him as a product manager who deeply understands the business problem and work with him step by step. Because he thinks out loud, he often records himself explaining the problem and gives Claude the transcript.